Firing a run at the right hour and getting dates right inside the run are handled in two separate places in the daily-brief quickstart for Claude Managed Agents, found in anthropics/claude-quickstarts. For dates, the agent reads the first message of the run, which says: "The reader's time zone is America/New_York. Work out every date in that zone." For the firing time, the deployment relies on its cron schedule. America/New_York therefore appears twice in `deployment.md`: once in the message body, and once in the frontmatter as the schedule's `timezone` field.

```yaml
schedule:
  type: cron
  expression: "32 7 * * 1-5"
  timezone: America/New_York
```